An architect evaluating the Model Context Protocol (MCP) for his team asks a supply-chain question: what stops a stranger, a hijacked account or a single company from quickly gaining control over the project?

SEP-2148, the MCP Contributor Ladder (created 2026-01-15, status Final), defines the project's roles and addresses security directly through four measures:

- Privilege escalation is graduated, with timeline requirements for advancement.
- Members are required to use two-factor authentication.
- Sponsorship, meaning the backing of a nomination, comes from multiple organizations to prevent capture.
- Maintainers must go through security onboarding.

For his review, the architect can match these to his worries. Timelines slow a newcomer's rise, two-factor authentication applies at the Member level, and the multi-organization rule targets dominance by one company. The onboarding requirement applies to Maintainers.